**Q: We corrected a rubric bug halfway through hill-climbing our Claude app against an eval. Do the earlier rounds still count?**

They may, and you can check. Re-grade every variant, meaning each version you tried, from its stored outputs using the corrected grader. Before you overwrite anything, put old and new grades side by side and answer two questions: how many cases moved, and did the ranking of variants change? If the variant that was best before the fix is still best, and its lead over the baseline (your starting version) held, carry on with the loop. A flipped ranking or a lead that shrank to noise means the earlier rounds chased the wrong signal.